**Advisor tool with a cheaper driver: the gating requirement**

The advisor tool is a Claude API cost pattern in which a cheaper model, called the driver, handles the work and consults an advisor on difficult cases. It matches traffic that is mostly routine with a few hard cases mixed in. The pattern depends on a gate: some cheap signal that decides when the consult happens. If no such signal exists, the driver is left to spot hard cases itself, and that is the situation in which to skip the pattern or watch it closely.